**Q: Exact config to auto-rerun `aws sso login` in Claude Code on Bedrock?**

Add this to your Claude Code settings file, replacing `myprofile` with your AWS SSO profile's name:

```json
{
  "awsAuthRefresh": "aws sso login --profile myprofile",
  "env": {
    "AWS_PROFILE": "myprofile"
  }
}
```

The `awsAuthRefresh` value is the command that Claude Code runs when it detects that your AWS credentials have expired, after which it retries the request with the refreshed credentials. The `env` block sets `AWS_PROFILE`, which makes `myprofile` the active AWS profile, the same one the sign-in command refreshes. In an interactive session you will see the command's output, such as a URL or code, though you can't type input to it.